**Foundation phase: technical configuration and policies**

Foundation is the first phase of a Claude for nonprofits rollout and covers technical setup and access. During it, admins complete user management and technical configuration. That configuration means SSO (single sign-on), with SCIM (a standard for provisioning user accounts) added on Enterprise plans. Admins also set the organization's data retention and sharing policies in this phase.